To give a Claude Tag bundle all the repositories in a GitHub account's Claude GitHub App installation without selecting them one at a time, and to have later additions covered too, choose the **Every repository in** option for that account when adding repositories. Clicking **Add** doesn't finish the grant on its own; it has to be confirmed with **Connect all**. Because this option always carries the **Read and write** level, it doesn't suit repositories that Claude should only read.